**Glossary: terms for preserved thinking on the Claude API**

**Preserved thinking.** The replay of a Claude model's earlier `thinking` blocks in later requests. Each block's `signature` records which model produced it, the conversation record and the previous thinking block.

**Model check.** The first test that a replayed block meets: does the model handling this request read blocks from the model that produced it? A block that fails is dropped and reported as `model_binding_mismatch`. Since this test comes first, a block that the current, older model cannot read never goes on to be judged for history edits.

**Prefix check.** The second test: is the conversation before the block unchanged? Claude Fable 5.1 and Claude Haiku 5.5 are among the models that run it, and Claude Haiku 4.5 does not. A model that is able to read another model's block applies this test to that block as well, so an edit made before an upgrade still counts as a break after it.

**`tool_schema_changed`.** A pattern reported with `prefix_binding_mismatch` when the definition of an existing tool was altered mid-conversation. The word covers a reworded description and a modified `input_schema` alike, so it does not say which of the two changed.

**`tool_set_changed`.** The pattern for a plain tool joining or leaving the tool list. The consequence matches that of an edited definition: thinking blocks minted earlier are invalidated.

**Reasoning lost by routing.** The first of two findings that a model switch can produce. The conversation went to a model that cannot read its thinking. It calls for a routing decision and is not a bug in the harness (the code that assembles requests).

**Switch-triggered edit.** The second finding: the switch caused the harness to change history, for example by stripping thinking blocks or re-rendering the system prompt. This one is a harness bug.